**Pass criteria for the MCP tunnel connection check on Docker Compose**

The connection check for a Claude Enterprise MCP tunnel on Docker Compose searches the tunnel client's log and has two pass conditions. The `relay authenticated` lines, which show that Anthropic accepted the connect token, must list your route names. No `at capacity` line may appear. The output to judge comes from running `docker compose logs tunnel-client | grep -E "relay authenticated|at capacity"` in the deployment directory.